**Which hostname belongs in the server certificate**

Preparing the server certificate for an MCP tunnel raises the question of which domain its SAN (subject alternative name) should use. The answer is an automatically assigned value ending in `.tunnel.anthropic.com`, for example `abcd1234.tunnel.anthropic.com`. The proxy's configuration needs it too, under `tunnel_domain`. This value is the tunnel domain; each tunnel gets one at creation, and the Claude Console shows it on the tunnel's detail page. On Claude Platform, MCP tunnels are available as a research preview.